Turning off thinking is possible on only a few Claude models. In the Claude Messages API, it is done with the `thinking` value below, on models that accept it; in Claude Managed Agents, thinking is always on. Lower effort is the better first step. Effort sets how readily and how deeply Claude thinks, and lowering it addresses routine requests that cost too much or take too long.

```python
thinking={"type": "disabled"}
```